**Where to set a Claude Desktop on 3P key in the browser**

To change a documented configuration key for Claude Desktop on third-party (3P) in a deployment run from the Enterprise Admin Console, an administrator fills in the field that corresponds to that key, since each field maps to one key. The fields are found on claude.ai: open **Organization settings** and go to the section named **Desktop 3P**. Keys whose values Anthropic supplies from the organization's own settings are outside the console's reach.